**Q: New to this. I uploaded my own Agent Skill to the Claude API and now I've changed a script in it. How do I update it, and do I pick the version number myself?**

You update a custom Agent Skill's files by creating a new version of that Skill. The API generates the version identifier for you, and it looks like `skver_01AbCdEfGhIjKlMnOpQrStUv`.

In a Messages request, the Skill's entry in the `container` parameter decides which version runs. Give it a specific `skver_...` ID to use exactly that one, or `"latest"` to always get the most recent. In Python, the second option looks like this:

```python
container = {
    "skills": [
        {
            "type": "custom",
            "skill_id": "skill_01AbCdEfGhIjKlMnOpQrStUv",
            "version": "latest",
        }
    ]
}
```